Some prompt rules should outlast a cleanup of stale, model-specific wording. In one support-desk example, an automated audit kept the quality bar, the refund window, and the tone requirement, and it listed them as intentionally unchanged. Its suggested edits arrived in diff form after the findings, so reviewing them meant reading a patch instead of a whole new prompt. The tool is the `prompt-audit` command of Claude Code's Claude API skill:

```text
/claude-api prompt-audit
```